Parsing thinking titles is something application code should avoid. These beta status lines, streamed by the Claude Messages API to say what Claude is working on, have three properties that can change: how they are worded, how many there are, and which language they use. A program can pass the latest title to the screen as it arrives, but it shouldn't extract values from the text or branch on its content.